# Onboarding notes: what a session can use in the Claude Agent SDK for TypeScript

New team members often assume that tools, skills and plugins are all available by default. Four changes to the Claude Agent SDK for TypeScript are worth learning first.

Task tracking depends on the model. Version 0.3.233 dropped `TaskCreate`, `TaskGet`, `TaskUpdate`, `TaskList` and `TodoWrite` from the default tool surface, the set of tools a session gets without being asked, on Claude Opus 4.8, Sonnet 5, Fable 5, Mythos 5 and newer models. There are three ways to keep them: name them in the `tools` option, reference them in `allowedTools`, or set an environment variable.

```
CLAUDE_CODE_ENABLE_TODO_TOOLS=1
```

Skills are selected through the `skills` option, whose validation version 0.3.221 tightened. A name with delimiters or control characters is rejected with a clear error, and so is a wildcard-form name. Enabling every skill has its own value:

```ts
skills: 'all'
```

Plugins can come from a zip file over HTTPS. Version 0.3.224 added the `source: 'archive'` plugin config variant to `Settings`, where `sha256` is optional:

```ts
{ source: 'archive', url: 'https://example.com/plugin.zip' }
```

Prompt hooks gained parity in version 0.3.238. The output of a `UserPromptExpansion` hook accepted `suppressOriginalPrompt` from that release, the same field that `UserPromptSubmit` hooks already had.